**Available in Cowork and the Code tab, but outside the BAA**

Being able to use a skill does not mean the organization's BAA covers it. In a Claude organization with the HIPAA configuration applied to Claude Code (local mode) and Cowork (local mode), skills fall outside the BAA even when they work. Members can reach the skills they enabled in Claude from Code tab sessions and Cowork sessions, on the condition that an Owner has turned on the setting named Skills.